Lena wants each run of her podcast-research agent limited to ten dollars. Her first draft puts `"10"` in the amount field, and a teammate stops her in code review.

In Managed Agents (beta `managed-agents-2026-04-01`), a session's spending cap is the `budget` argument to `client.beta.sessions.create`. It has type `"limit"` and a `max_list_cost` object with `currency` and `amount`. The amount is a string in cents, so ten dollars is `"1000"`, and her `"10"` would have meant ten cents. The cap applies to list cost, the token cost at public list rates, across every thread in the session, and the session pauses on reaching it.

This is the corrected Python SDK call, where `client` is `anthropic.Anthropic()` and `orchestrator` and `env` are her existing agent and environment:

```python
session = client.beta.sessions.create(
    agent=orchestrator.id,
    environment_id=env.id,
    budget={"type": "limit", "max_list_cost": {"currency": "USD", "amount": "1000"}},
    betas=["managed-agents-2026-04-01"],
)
```